**Could someone show one turn of a Python chat loop where Claude handles summarizing old context? I learn best from code.**

This uses threshold compaction (beta) with the Anthropic Python SDK and Claude Opus 5.6:

```python
client = anthropic.Anthropic()

messages = [{"role": "user", "content": "Help me plan a database migration"}]

response = client.beta.messages.create(
    betas=["compact-2026-01-12"],
    model="claude-opus-5-6",
    max_tokens=16000,
    messages=messages,
    context_management={"edits": [{"type": "compact_20260112"}]},
)

messages.append({"role": "assistant", "content": response.content})
```

The `betas` list sends the beta header, and the `context_management` argument enables the compaction strategy, which triggers at 150,000 input tokens by default. The final line stores all of `response.content`, so any `compaction` block carrying the summary stays in the history. Keep `max_tokens` at 16,000 or more on Claude Opus 5.6, because that limit also caps the summary.